The launch of a trivia night question writer depends on a Claude API option that the installed Rust crate has no type for. The developer is considering forking the crate to add the field by hand.

A fork isn't needed, since the Anthropic Rust SDK (beta) can use API features it has no types for. On the request side, `extra_field()` adds a parameter by name. On the response side, the `serde_json` crate (`cargo add serde_json`) turns the message into JSON, which can then be indexed by field name. Here `new_parameter` and `new_field` stand in for the real names:

```rust
let params = params.extra_field("new_parameter", true);
let message = client.messages().create(params).await?;
let fields = serde_json::to_value(&message)?;
println!("{}", fields["new_field"]);
```

When the response has no such field, the lookup yields null, so the question writer should treat null as "not present."